Fast mode is a Claude API option for generating long visible output faster, and it costs more. It comes second in order, after the output itself has been shortened. The other route to faster output is a different model, and that move is a migration. A faster model isn't automatically a faster task. Where the current model is larger than the task needs, sweep model and effort together on the project's eval instead of judging either one alone.